Lucía edits her Claude Code prompts with vim keybindings, and she wrote her custom bottom bar to print the current editing mode. Now the mode shows up twice: once in her own bar and once as `-- INSERT --` below the prompt.

Her bar is the Claude Code status line, and her script renders the `vim.mode` field from the JSON session data it receives. The duplicate is Claude Code's built-in indicator. The optional `hideVimModeIndicator` field of the `statusLine` setting suppresses that built-in `-- INSERT --` text:

```json
{
  "statusLine": {
    "type": "command",
    "command": "~/.claude/statusline.sh",
    "hideVimModeIndicator": true
  }
}
```

Setting it to `true` is intended for exactly this case, where the status line script renders `vim.mode` itself. Afterwards Lucía sees the mode once, in the format her own script prints.